**What Anthropic's long-output note asks Claude Fable 5.1 to reason about**

The long-output note is text appended to the user message when Claude Fable 5.1 runs at `xhigh` or `max` effort. It names the deliverables that it has in mind: a multi-section document, a large table or dataset, or a complete code file. For those, it directs extra effort to understanding the request, checking the inputs that the answer depends on, and settling the structure and other difficult decisions. It also gives its reason: composing the whole output as reasoning and again as the reply would double the turn's length without improving the result.